The Anthropic-hosted form of Microsoft Foundry, named Microsoft Foundry (hosted on Anthropic), matches Claude Models on Google Cloud model for model on classifier refusals. In the Messages API, these refusals (responses to requests that a safety classifier declined) are available on twelve models: Claude Fable 5.2, Claude Fable 5.1, Claude Fable 5, Claude Mythos 5.2, Claude Mythos 5.1, Claude Mythos 5, Claude Opus 5.6, Claude Opus 5.5, Claude Opus 5, Claude Sonnet 5.6, Claude Sonnet 5.5 and Claude Haiku 5.5. Microsoft Foundry (hosted on Azure) has a shorter list of its own.